**One speed switch, two Claude models**

A city library's "ask the catalogue" service has a config switch that makes Claude answer without reasoning first. The developer points the service at a different Claude model, leaves the switch on, and the Claude API refuses the requests.

The switch controls thinking, the reasoning tokens a model produces apart from its reply, and support for disabling it is not uniform. Some Claude models accept a setting that turns thinking off, or that turns off only up-front thinking, at some effort levels (effort sets how many tokens the model spends). Other models reject the setting.

The fix is to treat the `thinking` setting as a per-model choice. Before sending it, the developer confirms that the target model accepts it at the effort level in the request, then reruns the eval, because disabling thinking can cost quality.